The files `traces/<id>_rep<k>.json` give the claude-api skill's eval report builder a transcript for each case. They are expected in every variant directory, which means `baseline` as well as `v1`, `v2` and later versions of the Claude app being evaluated. When they are absent, the report offers no click-through from a case to its conversation, and the app's behaviour on that case can't be audited.